A real-estate listing agent is being ported to Amazon Bedrock (bedrock-runtime). Its interface shows Claude's short notes between tool calls, and the developer is unsure where the beta opt-in goes on the new platform.

Those notes are progress updates, displayed when `thinking.display` is `"updates"`. On bedrock-runtime, the beta name travels inside the request body, in the `anthropic_beta` array. The relevant part of the JSON body looks like this:

```json
{
  "anthropic_beta": ["thinking-display-updates-2026-08-18"],
  "thinking": {"type": "adaptive", "display": "updates"}
}
```

The Messages API on bedrock-runtime offers the beta for Claude Fable 5.2, Claude Mythos 5.2, Claude Fable 5.1, Claude Mythos 5.1, Claude Fable 5, Claude Opus 5.6, Claude Opus 5.5, Claude Sonnet 5.6 and Claude Sonnet 5.5. Amazon Bedrock, listed separately from bedrock-runtime, covers only five of those models.